All day, the analysts at a football-statistics site work in notebooks, and that is where they already inspect the prompts and transcripts of their Claude-powered match-recap writer. A new developer emails them sixty test inputs as an attachment in his own layout. Nobody opens it.

The sixty cases feed an eval, a graded test of the app, and they need approval from people who know the real traffic. The point of that review is that they actually read the cases, so the inputs belong in whatever the reviewers already use for prompts and transcripts: an existing viewer, a notebook they like, or a markdown convention.

Here that means loading the cases into the analysts' notebook. A plain markdown file, with a summary table and one section per case, is the default when a team has no such habit. A hand-written HTML page should be avoided, because case text is untrusted.